**Do a credential URL and a server URL have to be identical strings?**

They don't have to match character for character. An agent in Claude Managed Agents, a beta feature, might declare its MCP server with a capitalized host while the vault credential uses lowercase, or one side might end in a slash. Those gaps disappear, along with an explicitly written default port, because both addresses have scheme and host lowercased and default ports and trailing slashes stripped first. Path, subdomain and non-default port differences survive and prevent pairing. The two fields involved are the credential's `mcp_server_url` and the agent's `mcp_servers[].url`.